Overriding `execute` in a `BetaAbstractComputerToolset20260801` subclass changes which tools the Anthropic TypeScript SDK advertises. Ordinarily the beta computer toolset sends any tool you haven't overridden as `enabled: false`. Once `execute(ctx, name, input)`, the hook that every call passes through, is overridden, each tool counts as served and the model is offered the whole family. Use `configs` to switch off whichever tools your backend does not handle.

```ts
// MyDesktop overrides execute and does not serve zoom
const desktop = new MyDesktop(backend, { confirm, configs: { zoom: { enabled: false } } });
```